All 30,000+ employees of Bristol Myers Squibb are listed as having Claude access in the results of Anthropic's case study "Speeding up new medicine discovery." The pharmaceutical company widened its rollout as Claude Code caught on among its developers and data scientists. For the whole workforce, the product it then planned to introduce was Claude Cowork.